Aarash Heydari of Perplexity, where he was infrastructure engineer, spoke about future plans in Anthropic's customer story: "We're excited to work with Anthropic to further customize the Claude 3 models to behave in ways that are tailored specifically to our service." He went on, "There is immense potential in using Claude as a base model so that we can serve our users in the best possible way."